**Rollback plan for role-based permissions in Claude Enterprise**

The rollback plan reverses a migration to custom roles when a Claude Enterprise organization's role structure turns out to be misconfigured. First, turn off any organization-level features that were enabled as part of the migration. Next, change the affected members back to their previous built-in role, for example User. They immediately regain the static permissions of that role, and custom role permissions stop applying to them. Finally, adjust roles and groups as needed and migrate the members again.